**How the Claude Code base action coordinates several steps**

Running Claude Code from a GitHub workflow through the base action of anthropics/claude-code-action involves more than one step. To orchestrate these multiple steps, the project is built as a composite action, a choice its CLAUDE.md records among the key design patterns. Anyone wanting to see the steps themselves can read `action.yml`, which holds them next to the declared inputs and outputs.